# Troubleshooting: a Rust rmcp client cannot reach 2026-07-28 MCP features

**Symptom.** A Rust client for the Model Context Protocol (MCP), built on the rmcp crate, connects to a server but cannot use features of the `2026-07-28` revision. One such feature is a tool whose `outputSchema`, the JSON Schema describing its structured result, has an array at the root.

**Check the negotiated version.** After connecting, ask the session which protocol version was agreed:

```rust
let protocol_version = session
    .peer_info()
    .map(|info| info.protocol_version.to_string())
    .unwrap_or_else(|| "unknown".to_string());
println!("Connected over protocol {protocol_version} with tools: {tool_names:?}");
```

Here `tool_names` is the list of tool names fetched from the server. The word `unknown` appears only when the session has no peer info.

**Likely cause.** The client opened its session with rmcp's `serve` method. Used alone, `serve` performs only the legacy `initialize` handshake, and under that handshake a server cannot offer the current revision's features.

**Fix.** Call `serve_with_lifecycle` on the `ClientConfig` and select `ClientLifecycleMode::Auto`:

```rust
let session = config
    .serve_with_lifecycle(
        process,
        ClientLifecycleMode::Auto {
            preferred_versions: vec![ProtocolVersion::V_2026_07_28],
            legacy_version: Some(ProtocolVersion::V_2025_11_25),
        },
    )
    .await?;
```

`process` is the server's child process. In `Auto` mode, rmcp first probes `server/discover` for `2026-07-28`. The `2025-11-25` `initialize` handshake remains available as the fallback, so the printed version shows which path was taken.

**A related assumption to remove.** Client code that expects every `outputSchema` to describe an object is too narrow. The root of that schema may be any JSON Schema, so an array-rooted schema is valid and should be handled like any other.